**I remember Claude Messages API responses having little more than content and usage. What fields should my parser expect now?**

Expect more than that if you follow the beta reference. Its example of a successful (200) response from `POST /v1/messages` has `"type": "message"`, `"role": "assistant"` and an `id` starting with `msg_`, such as `msg_013Zva2CMHLNnXjNJJKqJ2EF`.

The remaining top-level fields are `content`, `model`, `stop_reason`, `stop_sequence`, `stop_details`, `usage`, `container`, `context_management`, `diagnostics`, `incomplete_content` and `input_transformations`.

In that example, `model` is `claude-opus-5-5`, `stop_reason` is `"end_turn"`, and `content` holds one text block reading "Hi! My name is Claude." Three top-level fields are `null` (`stop_sequence`, `stop_details` and `diagnostics`), and `input_transformations` is an empty array, so your parser should handle those values.